**Inspecting a failed API call in PHP**

To read an API error's code, type, message or details in the Anthropic PHP SDK, catch an `APIStatusException` and call the matching method. These accessors date from version 1.5.0, released on 2026-11-04, which also introduced dedicated exception classes keyed to HTTP statuses and API error codes. New error type values and types for error details came in the same version.

```php
// $e is a caught APIStatusException
$e->getErrorCode();
$e->getType();
$e->getAPIMessage();
$e->getDetails();
```